To find out which scheduled jobs Claude has in a channel, ask Claude which ones are set up, and it replies with the list. To alter one or switch it off, name it; any member of the channel can do this. These scheduled jobs are Claude Tag routines, and on-call examples include a Monday handoff post and a recurring check of the alerting dashboard.